**A refused call from the plugin's copy of a connector**

A refusal from a tool prefixed `mcp__plugin_small-business_` does not by itself show that a service is disconnected. In Anthropic's small-business plugin that prefix marks the manifest copy of a connector (`small-business:<manifest key>`), and the owner may have registered the same connector separately. If the owner's entry is live, the plugin says Claude has no reason to fall back to a skill's degradation path or to request exports. The authorized registration is the one to use, and the owner's takes precedence when both are authorized. The rule is written in `connector-neutrality.md`.